**What an organization learns about its members in Claude Academy**

Two kinds of activity take place in Claude Academy, and they are treated differently. The first is coursework: enrolling, finishing and earning a completion badge. The second is conversation with Claude, available when the organization's "Claude in Academy" setting is on. That setting lets members ask Claude about what they are learning and use lesson tools that quiz them on a passage or turn it into a diagram. With the setting off, those features are hidden, while sign-in, courses and badges remain available.

Coursework is visible through Org reports, the organization's report on its learners, and through its CSV download. For each member, the report shows the courses they enrolled in, their status, their email address or Claude account ID, and the dates on which they enrolled, finished and earned a badge. It leaves out quiz scores, attempts and time spent, so an admin can tell that a member finished a course but not how many tries a quiz took.

Conversation does not appear in the report at all: Org reports never show what members asked Claude. The questions and their answers aren't saved to chat history in either Academy or Claude, so a member won't find them among past chats. They also aren't added to memory, and they aren't used to train models. This does not mean they are discarded at once. Questions and answers are retained under the data retention settings that the organization already has.